**Q: So do I connect to the MCP server first and hand it my client ID and secret, and then it gives me a token back?**

The order and the recipient are both different. With the OAuth Client Credentials extension for the Model Context Protocol (MCP), the credentials go to the authorization server, the service that issues access tokens. Your client must request an access token from it using the client credentials grant before connecting to the MCP server. Once it has the token, the client passes it in the `Authorization` header of its HTTP requests to the MCP server:

```
Authorization: Bearer <access_token>
```

These tokens expire, so the client also needs logic to fetch a new one before expiry.